When the `enabled` or `environment_id` setting comes from a Slack channel, that channel is identified by a String starting with `slch_`. A parent channel named as the origin of `enabled` has an identifier with that prefix too. The Anthropic Terraform provider's `anthropic_beta_claude_tag_slack_workspace` data source uses one attribute name, `slack_channel_id`, for both cases. It sits in `sources.enabled.slack_channel` and `sources.environment_id.slack_channel` for the channel, and in `sources.enabled.slack_parent_channel` for the parent channel.